An attempt, in Claude API server-side fallback (beta), is one run of the request on one model. The requested model goes first, and after a safety classifier refusal a fallback model can run next. A `fallbacks` list holds 1–3 entries that run in order, one attempt each, so a single request can span several different models. The response reports the billing for each of those attempts. Apart from `usage.speed`, it doesn't report the settings that an attempt resolved to.